**Core Maintainer group sponsorship under SEP-3398**

Sponsorship by the Core Maintainer group is one of two sponsorship paths in SEP-3398, the Model Context Protocol (MCP) Release Cycle Updates proposal accepted on 2026-10-14; the other is sponsorship by a Working Group. The Core Maintainer path is the direct route for process changes, proposals spanning multiple groups, and topics without an established Working Group. Relevant Working Groups are still consulted to preserve domain feedback, and review and acceptance requirements are the same on both paths.